**Decision guide: choosing `jwks` for a Claude Platform federation issuer**

A federation issuer is the Workload Identity Federation (WIF) resource that registers an OIDC identity provider with your organization. Issuer IDs start with `fdis_`. When you create one through the Admin API, the `jwks` field tells Anthropic how to obtain the provider's signing keys. The field is a discriminated union, so its `type` value selects one of three shapes: `discovery`, `explicit_url` or `inline`.

**Can the provider be reached from the public internet?** If it cannot, upload the key set yourself with `{"type": "inline", "keys": [...]}`.

**Does the provider serve `/.well-known/openid-configuration` at the issuer URL?** If so, use `{"type": "discovery"}`, which has no other field to fill in.

**Do you want to name the key endpoint yourself?** Use `{"type": "explicit_url", "url": "..."}`, which points Anthropic straight at a JWKS endpoint.

GitHub Actions is a discovery case. With the Python SDK and a token carrying the `org:admin` scope, the registration is:

```python
client = anthropic.Anthropic()

issuer = client.organization.federation.issuers.create(
    name="github-actions",
    issuer_url="https://token.actions.githubusercontent.com",
    jwks={"type": "discovery"},
)

print(f"id: {issuer.id}")
print(f"issuer_url: {issuer.issuer_url}")
```

Settle the configuration with one limit in mind. Once an issuer backs a federation rule (the binding between an issuer and a service account) whose `oauth_scope` is something other than `workspace:developer` or `workspace:inference`, OAuth callers can no longer update that issuer. A rule scoped to `org:admin` triggers this restriction.